# Claude calling its tools from scripts

Claude Code has an experimental feature where Claude writes scripts and those scripts call Claude's tools. It doesn't start by default: each user has to switch it on in their own Claude Code `settings.json` file. Administrators of Code in Claude Desktop on third-party (3P), the app's embedded Claude Code interface, will meet this feature under the name Code Mode.